# Pairing session: seeing which tool Claude called in PHP

*Two developers are working with the tool runner in Anthropic's PHP SDK, a beta helper that runs tools for Claude. Their model is Claude Opus 5.6.*

**Ines:** My loop prints answers, but I can't tell whether my tool ran.

**Tomas:** You are echoing only text. A message's `content` may also hold tool calls, which arrive as `BetaToolUseBlock`. Import it from `Anthropic\Beta\Messages`, the same namespace as `BetaTextBlock`, and print its `name`.

```php
$client = new Client(); // Anthropic\Client

$runner = $client->beta->messages->toolRunner(
    maxTokens: 1024,
    messages: [['role' => 'user', 'content' => "What's 15 + 27?"]],
    model: Model::CLAUDE_OPUS_5_6,
    tools: [$calculateSum],
);

foreach ($runner as $message) {
    foreach ($message->content as $block) {
        switch (true) {
            case $block instanceof BetaTextBlock:
                echo $block->text, "\n";
                break;
            case $block instanceof BetaToolUseBlock:
                echo "[Tool call: {$block->name}]\n";
                break;
        }
    }
}
```

**Ines:** Which name shows up there?

**Tomas:** The one in your `definition` array, `'name' => 'calculate_sum'`. PHP has you spell it out. Java differs, since it snake-cases the input class, turning `CalculateSum` into `calculate_sum`.

**Ines:** My closure reads `$input->a`. Is that right?

**Tomas:** No. PHP delivers an associative array, so use `$input['a']`. Field access like `input.a` is how Java and Ruby tools read their arguments. The closure also returns a string, so cast the sum:

```php
run: fn (array $input): string => (string) ($input['a'] + $input['b']),
```

**Ines:** And if I return several values later?

**Tomas:** Put them in an array and return `json_encode([...])`.